A developer is preparing a demo of a travel-booking agent and wants one run disconnected from the MCP servers it normally uses. She empties the server list for that run and gets a 400 error.

Claude Managed Agents (beta) allows per-session changes through an `agent_with_overrides` object, but clearing `mcp_servers` fails while the session's effective `tools` still holds an `mcp_toolset` entry that references one of the agent's servers. Because she omitted `tools`, the session inherited those entries from the agent. The fix is to override `tools` in the same request so that they are gone. This agent has no skills and the demo needs no tools, so in Python:

```python
demo = client.beta.sessions.create(
    agent={
        "type": "agent_with_overrides",
        "id": agent.id,
        "tools": [],
        "mcp_servers": [],
    },
    environment_id=environment.id,
)
```

To keep other tools, she would list them all and leave out the `mcp_toolset` entries. An empty `tools` array is itself rejected when effective `skills` is non-empty.